**What is this `fallback` block in my response content?**

*I turned on the beta server-side `fallbacks` parameter for `claude-fable-5-2`, and now `response.content` sometimes has a block that isn't text. Its type is `"fallback"`. What is it telling me?*

It marks a switch point. With server-side refusal fallbacks, the Claude API re-runs a declined request on a fallback model in the same call, and it adds one `fallback` block for each model that ran and declined in that turn. In the block, `from.model` is the model that declined and `to.model` is the model that continued. To log the handoffs with the TypeScript SDK, loop over the response from `client.beta.messages.create`:

```typescript
for (const block of response.content) {
  if (block.type === "fallback") {
    console.log(`${block.from.model} declined; ${block.to.model} continued`);
  }
}
```